Kenji, who maintains a Windows support desk client, has spent an afternoon searching the participant object for a getter that leads to a customer's shared screen. Every other feature he needed could be found by walking from the root SDK object or from a user, so he assumed this one could be too.

The Zoom plugin's singleton hierarchy guide, in Anthropic's knowledge-work-plugins repository, explains why the search fails. In the Zoom Video SDK, `IZoomVideoSDKShareAction` represents a specific share stream. It is valid only within the callback context, and it cannot be reached by navigating from user objects.

The way to get one is to receive it: the SDK passes `IZoomVideoSDKShareAction* pShareAction` to `onUserShareStatusChanged`. Kenji does his subscribing inside that callback, through `pShareAction->getShareCanvas()` or `pShareAction->getSharePipe()`.